**Blackbaud connector in Claude: what it does**

The Blackbaud connector gives Claude secure access to an organization's Raiser's Edge NXT fundraising data. Once it is connected, a user can look up donor profiles, review gift history, search events and draft personalized communications by writing requests in natural language. Access has a fixed boundary: Claude only accesses data that the user's Blackbaud account authorizes, so records outside that account's authorization are not available to Claude through the connector.